The configuration for a construction firm's site-diary summarizer lists two Claude models on Amazon Bedrock's `bedrock-runtime` endpoint, one recent and one older. The recent entry starts with `global.` and the older one starts with `anthropic.`. A new hire wonders whether the extra leading word is only for recent models.

Both entries need it. On `bedrock-runtime`, a call passes an inference profile ID, which is the base model ID with a prefix such as `global.` or `us.` placed in front:

```text
global.anthropic.claude-opus-5-5
```

The requirement holds for dateless IDs of the 4.6 generation and later, and equally for earlier models with dated IDs such as `anthropic.claude-haiku-4-5-20251001-v1:0`. The new hire adds a prefix to the older entry after checking which prefixes that model has in the API model IDs table for Claude on Amazon Bedrock (`bedrock-runtime`).